**Q: Our discharge notes can run very long. How is Anthropic's clinical-note-extract skill meant to handle reading them, and could it skip the end without telling me?**

A: The skill, in the anthropics/healthcare repository, instructs Claude to read the full note once. Any section headers, such as HPI, PMH, Medications or Assessment/Plan, are noted and later serve as `location` hints that say where in the note a value was found. When a note is so long that Claude cannot hold all of it reliably, it is told to say so in the output `flags` and then process the note section by section. Silently processing only part of a note is explicitly forbidden, so the length problem should show up in the flags.